**Sending user text and a finished async result together on a thread**

Imagine that an async tool call finishes just as the user writes a follow-up, on a Claude Messages API message thread. Both can be new content for the next request, which is a continue request. Order decides whether it works. The call's late result must sit in the request's first message and precede the text there. Any other spot in `messages` risks either a 404 error or the error `unexpected tool_use_id`. Running results, which report a call as still in progress, also travel on continue requests as new messages.